**Plan mode and `PreToolUse` approvals in Claude Code**

Plan mode, one of Claude Code's permission modes, limits what hook approvals can do for file edits. A `PreToolUse` hook runs before a tool executes and can return `"allow"`. In plan mode, that `"allow"` changes nothing for a file edit: the edit receives the same prompt, block, or approval that it would receive with no hook at all. The limit lifts once you approve the plan or switch to another permission mode.